The roster prompt in Claude Academy's course "Building Effective Human-Agent Teams" ends with two instructions for the AI that is proposing a human-agent team roster. Decisions that need judgment must stay with a person and be identified, and the reply must close with a one-sentence north star (the team's goal) that the human can correct.

```text
Keep every decision that needs judgment with a person and say which ones those are. Finish with the one-sentence north star you think this team is working toward, so I can correct it.
```